A documentation platform team wants Claude in Slack to consult three repositories without editing them. To save typing, the developer puts a wildcard for the whole organization in the look-only list.

That form doesn't belong there. In the Claude Tag API (beta, Claude Enterprise organizations only), a Bundle has a write access list, `repositories`, and a read-only list, `read_only_repositories`. Only `owner/repo`, which names one repository on github.com with `owner` being a GitHub organization, works in both. The forms `owner/*`, `host/owner/repo` and `host/owner/*` go in the write access list alone.

Read-only repositories have to be named individually:

```json
{"read_only_repositories": ["acme/guides", "acme/sdk", "acme/examples"]}
```

Because the host-prefixed forms name repositories on a GitHub Enterprise host, those repositories have no entry form that the read-only list takes.